**For an architecture write-up: where does the CA key live under each certificate option for MCP tunnels in Claude Enterprise?**

Two of the three options put the certificate authority (CA) key in the same place.

| Option | Location of the CA key |
| --- | --- |
| Setup token | In the deployment |
| Your own CA | In the deployment |
| Your own server certificate | In your own certificate system |

The middle row is easy to get wrong: creating the CA yourself doesn't move its key out of the deployment. If the key must stay out, you need the "your own server certificate" option. That choice also means you issue, check and renew the server certificate for the tunnel stack's proxy.